**Q: A call to my MCP server is failing. Where do I see the raw traffic and logs in the Inspector TUI?**

Three tabs in the MCP Inspector's terminal interface cover this, each at a different layer.

The Protocol tab (`p`) holds the JSON-RPC history: requests, responses, and notifications. The Console tab (`o`) shows the `stderr` output of a connected stdio server process. The Network tab (`n`) shows HTTP traffic for SSE and Streamable HTTP servers, and it labels Server Card and AI Catalog requests `DISC`, so you can tell them apart from other requests.

Console and Network appear only for the transports they apply to, so use Console for a stdio server and Network for an SSE or Streamable HTTP one.